Most days Florin edits a subtitle-cleanup tool on a MacBook, but he also has a Linux desktop at home. He wants to sign in to the Claude API on each and needs to know how to get `ant`, the Claude Platform command-line tool, onto both.

The MacBook gives him two choices. Homebrew is the macOS option:

```bash
brew install anthropics/tap/ant
```

The install script is the other, and it covers macOS, Linux, and Windows Subsystem for Linux (WSL):

```bash
curl -fsSL https://platform.claude.com/install/ant.sh | sh
```

Since the curl command works on both of his machines, Florin can remember just that one. If he prefers to manage Mac tools with Homebrew, he uses `brew` there and curl on the Linux desktop. After installing, `ant auth login` signs him in through the browser and stores an access token on that computer.